**How to write the Protocol Deviations section with the clinical-trial-protocol template**

These steps follow section 10.1.10, "Protocol Deviations", of FDA-Clinical-Protocol-Template.md, the template for NIH-funded Phase 2 and 3 trials in the clinical-trial-protocol skill of Anthropic's anthropics/healthcare repository. Steps 3 to 7 draw on its example text, which is meant to be customized.

1. Describe the plans for detecting, reviewing and reporting deviations. Provisions for approving deviations can also be described.
2. State that deviations are not allowed, unless a statement is included in the investigator agreement.
3. Define the term. The example treats a protocol deviation as any noncompliance with the protocol, International Conference on Harmonisation Good Clinical Practice (ICH GCP) or Manual of Procedures (MOP) requirements, whether by the participant, the investigator or the study site staff. The site develops corrective actions and implements them promptly.
4. Cite the ICH GCP basis: 4.5 Compliance with Protocol (4.5.1, 4.5.2, 4.5.3), 5.1 Quality Assurance and Quality Control (5.1.1) and 5.20 Noncompliance (5.20.1, 5.20.2).
5. Fill in the deadlines. The site investigator uses continuous vigilance to identify and report deviations within `<specify number>` working days of identifying the deviation, or within `<specify number>` working days of the scheduled protocol-required activity.
6. Name the recipients. Every deviation must be addressed in study source documents and reported to the `<specify NIH Institute or Center (IC)>` Program Official and to `<specify Data Coordinating Center or sponsor>`.
7. Cover the Institutional Review Board (IRB). Deviations must be sent to the reviewing IRB per its policies, and the site investigator is responsible for knowing and adhering to that IRB's requirements. Further handling details go in the MOP.